Picture an MCP (Model Context Protocol) server on the 2026-07-28 schema that returns a weather tool with a 48x48 PNG icon, hints that more results may follow, and lets any client or intermediary cache the answer for five minutes. Its reply to `tools/list` has this result:

```json
{
  "resultType": "complete",
  "tools": [{
    "name": "get_weather",
    "title": "Weather Information Provider",
    "description": "Get current weather information for a location",
    "inputSchema": {
      "type": "object",
      "properties": {
        "location": { "type": "string", "description": "City name or zip code" }
      },
      "required": ["location"]
    },
    "icons": [{
      "src": "https://example.com/weather-icon.png",
      "mimeType": "image/png",
      "sizes": ["48x48"]
    }]
  }],
  "nextCursor": "next-page-cursor",
  "ttlMs": 300000,
  "cacheScope": "public"
}
```

This object is the schema's sample `ListToolsResult` with a cursor and a TTL.